**The Message Batches API from beta to early 2025**

Some workloads have no user waiting on the answer: tagging an archive, say, or rewriting a product catalog. The Claude API serves them through the Message Batches API, which accepts a large set of messages and processes it asynchronously, meaning that results arrive later instead of in an immediate response. Its first months went through four steps.

*October 8, 2024: beta.* The Message Batches API opened in beta, offering asynchronous processing of large batches of queries for 50 percent less cost.

*December 17, 2024: no beta header.* A beta header is a request header that opts a call into a beta feature. On this date batches became available without one, together with the Models API, the Token counting API, prompt caching and PDF support. The batch price was again given as 50 percent of the standard API cost.

*December 19, 2024: deletion.* Two days later, the Message Batches API gained a delete endpoint.

*January 10, 2025: better caching.* Anthropic optimized prompt caching support inside batches to improve the cache hit rate, which is how often a request reuses cached content.

The last step matters for batches in which many requests open with identical text. Prompt caching stores prompt content for reuse, and in December 2024 it was described as reducing costs by up to 90 percent and latency by up to 80 percent. Both numbers are upper bounds, and the price of a cache read differs by model. A further update on January 15, 2025, simplified caching: once a request set a cache breakpoint (the marker that asks for caching), the API automatically read from the longest prefix it had previously cached.